Office manager Rosalind is about to connect her architecture firm's Slack workspace to Claude Tag, through which Claude replies in Slack. She asks two things first: whether the workspace will be stuck with today's model, and whether Claude's tables will be cramped in a thread.

The Claude Code 2.1.282 changelog lists a Claude Tag change for each. Newly connected Slack workspaces follow the current default model instead of keeping whichever model was the default when they were connected. The change is stated for newly connected workspaces, which includes Rosalind's.

The second change concerns the bordered cards Claude uses in Slack replies for plans, tables and details. These now render wide by default instead of at a narrow width, so Rosalind gets the wide cards by default.